**Q: Zoom MCP meeting search: which tool, which arguments?**

The tool is `search_meetings`. The example in the Zoom plugin's zoom-mcp skill passes four arguments: `q` for the search query, `from` and `to` for the date range, and `page_size`. Dates in the example are written as YYYY-MM-DD.

```text
search_meetings
  q: "Q4 budget discussion"
  from: "2026-03-01"
  to: "2026-03-06"
  page_size: 20
```

This call searches for "Q4 budget discussion" in meetings from March 1 to March 6, 2026, with a page size of 20. Searching is only the first step of the skill's workflow on the Zoom MCP server. The second is to choose one meeting from the results and retrieve its assets with `get_meeting_assets`.